A QA engineer tests his Claude Code plugin from a marketplace folder on his own disk. The hook crashes on a missing npm package, although the plugin has a `package.json` and a lockfile, and no `node_modules` folder has appeared.

His setup explains it. The plugin is listed by a relative path in a marketplace he added from a local path, so Claude Code loads it in place instead of copying it into the cache. Claude Code installs Node.js dependencies into the copied version directories that it creates, and it doesn't install them into the source directory of a plugin loaded this way.

He has two options. He can install the packages in the source directory himself, or he can install them from a hook into `${CLAUDE_PLUGIN_DATA}`, the plugin's persistent directory, which is kept across updates.